Saved chats from a billing help bot record what was searched and what came back, but the export dropped the identifiers that tie the two together. A developer now has to rebuild those chats as test cases about Acme Dashboard's plans.

In a Claude Messages API conversation, the search call sits in the assistant turn as a `tool_use` block. The Python SDK's type for it is `ToolUseBlockParam`, imported from `anthropic.types`:

```python
from anthropic.types import ToolUseBlockParam

call_id = "toolu_01A09q90qw90lq917835lq9"

assistant_turn = {
    "role": "assistant",
    "content": [
        ToolUseBlockParam(
            type="tool_use",
            id=call_id,
            name="search_knowledge_base",
            input={"query": "Acme Dashboard pricing plans"},
        )
    ],
}
```

The `name` matches the custom tool passed in `tools`, and `input` follows that tool's input schema. The next message has the `user` role and carries a `tool_result` block with the `search_result` blocks that were found. Its `tool_use_id` repeats the same `id`, so holding the value in one variable keeps the pair consistent.